Handing your own results to the Python tool runner (beta) for the Claude API with `runner.append_messages(message, tool_results)` looks like a way to veto a tool call, but the decorated function executes all the same. From inside the loop, only exiting prevents it. A bare `break` leaves the tool call pending, so the correct order is `runner.close()` followed by `break`. If the agent should continue after a refusal, gate inside the tool function and return a "user declined" result.